**"The user declined the request," but they say they didn't**

*Our app shows "You declined" whenever Claude Platform OAuth linked billing returns `access_denied` with `the user declined the request`. A customer swears they never cancelled. Surely that text means they did?*

It doesn't. In this beta, that `error_description` is shared by several causes: the person clicked **Cancel**, the approval page had no organization to offer, your **Who can link** setting blocks everyone, or your app isn't live and the person isn't a test user. The text can't tell these apart.

Check your app first, since the last two are yours to fix. If the settings are fine, say that linking didn't complete, without assuming a refusal. Ask which Claude account they signed in with and what role they hold in the organization they want to link.